A retired teacher is putting together a family history booklet. His nephew sent photos in a format he has never heard of, and he is worried that changing them will spoil something or cost money.

His questions match `convertfile-conversions`, one of the two components of the Convertfile plugin in the Claude marketplace. It does two jobs. First, it converts a picture, a sound or a text file with Convertfile. Second, it answers what a file format is and how a conversion goes, covering what the conversion keeps and loses, the settings, and whether it is free.

With the plugin added to Claude, he can start by asking what the unfamiliar photo format is. Next he can ask what a conversion would preserve or drop, which settings apply, and whether there is a charge. Once he has those answers, he can ask for the pictures to be converted.